What can a textbook-rental subsidiary's monitoring page show while the holding company leaves its own switch off? The developer runs a Claude Console organization linked under the holding company's Claude Enterprise parent, has accepted the Enterprise Frontier Safeguards (EFS) terms, and needs a feature list for the sprint.

While the parent's Compliance API is off, four Compliance API features work, and each requires a credential restricted to the subsidiary's organization:

- Activity Feed, Access Transparency events included: `GET /v1/compliance/activities`
- Transparency log: endpoints under `/v1/compliance/transparency_log/`
- Safety Cases and Safety Notices: endpoints under `/v1/compliance/review/cases` and `/v1/compliance/review/notices`
- Flagged messages: `GET /v1/compliance/review/items/{item_id}`

Reading a flagged message takes an access token instead of a key. All remaining endpoints, including users, groups, roles, chats, files and projects, return errors, so those panels come off the list.